**`shell` in Claude Code skill frontmatter**

The `shell` field in a Claude Code skill's `SKILL.md` selects the shell for the skill's `` !`command` `` and ` ```! ` blocks, the forms that mark injected commands. It accepts `bash` or `powershell`. The default is `bash`, except on Windows without Git Bash, where the default is `powershell`. Setting `powershell` runs these commands via PowerShell when the PowerShell tool is enabled.

```yaml
---
name: my-skill
shell: powershell
---
```